Engineers at Wei's manufacturing company keep downloading ready-made Claude add-ons written by outsiders. Wei, on the security team, opens each zip file by hand to look for harmful instructions or code and can't keep up.

Skill scanning, a feature of the Claude Enterprise plan, automates this check. Skills are packaged workflows that Claude can use, and plugins can bundle them. When scanning is on, Claude checks each third-party skill and plugin that users upload or edit for malicious content before it can run. The setting is called **Skill and plugin security scanning** and sits on the "Policy" tab of **Organization settings > Plugins & skills**. Wei should first confirm how the organization is configured. Scanning isn't available for organizations using customer-managed encryption keys (CMEK), zero data retention (ZDR), or HIPAA configurations.